**I've hit “This account is already linked somewhere else” five times now. How long should I wait before trying again?**

No wait will fix it, and neither will a sixth attempt. Anthropic's Verification Portal lets a cloud account, whether an AWS account, a Google Cloud project or an Azure subscription, hold a link in just one place at any moment. While the existing link stands, each retry gets the same message.

Start by finding out where the link is: see whether one of your other organizations has it. If the account needs to move to the organization you're working in, that goes through your account team or Anthropic support, so contact one of them.